**How does the employment-legal investigation skill wrap up after it produces something? Fixed menu?**

It ends with a next-steps decision tree, a set of options for what to do next, and the menu is not fixed. The internal-investigation skill in Anthropic's claude-for-legal employment-legal plugin tells Claude to follow the `## Outputs` part of the plugin's CLAUDE.md and to customize the options to whatever was just produced.

Five default branches serve as the base: draft the X, escalate, get more facts, watch and wait, and something else. The skill calls these "a starting point, not a lock-in." Choosing among the branches is left to the attorney, or in the skill's words, "The tree is the output; the lawyer picks."